**Cortellis Regulatory Intelligence: what the connector is**

Cortellis Regulatory Intelligence is a connector listed in the Claude marketplace on claude.com. It comes from Insira, and its tagline reads "Trusted Regulatory Answers, by Insira". A connector in this sense is a link between Claude and content that another company holds. The descriptive text of the listing calls this one the Cortellis Regulatory MCP, so the two names refer to the same offering.

The content on the other side of the link is Insira's global regulatory content. The listing applies two adjectives to that content, "trusted" and "human-curated", and both are the listing's own characterization of what Insira supplies.

Users approach the content by asking questions in natural language, meaning ordinary phrasing of the kind used in speech or writing. According to the listing, the Cortellis Regulatory MCP returns answers that are accurate and referenced, and it supports them with authoritative regulatory sources. The word "Answers" in the tagline matches this question-and-answer pattern.

Under the heading "Tools", the listing has a single entry:

```
Cortellis_Regulatory_Intelligence_Agent
```

Three similar names therefore appear together and are worth keeping apart. Cortellis Regulatory Intelligence is the title of the marketplace entry, Cortellis Regulatory MCP is the name used in its description, and `Cortellis_Regulatory_Intelligence_Agent` is the identifier of the one tool that the connector lists.